**Editor's corrections to a draft wiki page on end-customer ZDR**

A teammate drafted internal instructions for offering zero data retention (ZDR) to our customers ("end customers") on Claude Platform. Five lines needed fixing.

*Draft: "Mark eligible customers, then sort out routing."*
The order is wrong. Check end customers against Anthropic's criteria first, for instance by matching them against Anthropic's eligibility list on our own systems. Then separate eligible traffic from the rest. Marking comes after user profiles are created, with one profile for each end customer we mark.

*Draft: "Export customer brand names."*
The list of end customers needs each company's legal name and primary domain.

*Draft: "Legacy ZDR is always required."*
It is a prerequisite when traffic is separated by workspace.

*Draft: "Paste the customer export into Claude Code and ask it to compare."*
Neither end-customer names nor the eligibility list may be pasted into Claude Code. Its job is writing the code for the check. Run `claude update`, then enter this prompt in the repository that builds our requests:

```text
/claude-api customer-zdr-eligibility
```

Add a warning that the prompt won't work with telemetry off, through a cloud platform, or through a Claude apps gateway.

*Draft: "Click through whatever the Verification Portal shows."*
Three situations call for the Anthropic account team before going further with the Platform Zero Data Retention terms. The portal may not display the terms. It may offer to link our organization to another, which we couldn't undo ourselves. Or we may have accepted ZDR terms earlier or have only non-promptable offerings, in which case we might not need these terms.